**If I ask Claude to explain its reasoning for a SQL query, how do I stop the explanation from getting mixed into the query text?**

Give each one its own XML tag. The chain-of-thought prompt in the Claude Cookbook guide "Text to SQL with Claude" (September 23, 2024), meaning a prompt that has the model work through a problem in steps, is built by the Python function `generate_prompt_with_cot(schema, query)`. After the schema, the examples and the user's question, the prompt closes with two instructions:

```
Within <thought_process> tags, explain your thought process for creating the SQL query.
Then, within <sql> tags, provide your output SQL query.
```

The reasoning comes first, inside `<thought_process>`, and the final query follows inside `<sql>`, so the two come back in separate tags. The guide's code uses `claude-sonnet-5-5` through the Claude API.